**New to Claude Managed Agents here. Once I've made a memory store, what else can I do to the store itself?**

A memory store is the beta feature that lets an agent carry information, such as user preferences or project conventions, across sessions. Stores support six operations: `create`, `retrieve`, `update`, `list`, `archive`, and `delete`.

Three of them have behavior to know up front. `list` returns the workspace's stores and leaves archived ones out by default. `archive` makes a store read-only, blocks attaching it to new sessions, and can't be undone. `delete` permanently removes the store with all of its memories and versions. These act on the store as a whole; individual memories and their version history have separate calls, found under `memories` and `memory_versions` in the Python SDK.